Marcus hard-coded a path from his own laptop into his Claude Code plugin so that it could find the bundled `server.js`. Before sharing the plugin with colleagues he wants that path gone, and he worries that a folder name containing a space will break the launch.

Claude Code substitutes `${CLAUDE_PLUGIN_ROOT}` and the other plugin path variables in three fields of a plugin's MCP server configuration: `command`, `args` and `env`. He can write this in `.mcp.json` at the plugin root:

```json
{
  "mcpServers": {
    "db": {
      "command": "node",
      "args": ["${CLAUDE_PLUGIN_ROOT}/server.js"]
    }
  }
}
```

The space needs no special handling. Each element of `args` reaches the program as a single argument, so Marcus adds no extra quotation marks around the path.